Prize counters at an arcade use Claude Sonnet 5.5 to work out which item combinations a ticket balance can buy. The service runs at `low` effort with structured outputs, which return JSON matching a schema. Once in a while a call runs long and ends with `stop_reason` set to `"max_tokens"`. The developer's first idea is an enormous limit.

With structured outputs at `low` and `medium` effort, Claude Sonnet 5.5 occasionally keeps thinking until it reaches `max_tokens`. At `high` effort and above, this almost never occurs, so raising effort is one remedy.

The limit itself needs two bounds. It must leave room for the thinking and the JSON, since thinking counts toward `max_tokens` even when it isn't returned. It should also be no higher than the arcade is willing to spend on a single attempt. Any response that stops on `"max_tokens"` is treated as failed and retried.